**Q: I can't find an append command for memory files. How would Claude add to the bottom of a to-do list, or the top?**

Both go through `insert`. In the Claude API memory tool, this command places `insert_text` after the line given in `insert_line`:

```json
{"command": "insert", "path": "/memories/todo.txt", "insert_line": 2, "insert_text": "- Review memory tool documentation\n"}
```

Here the new item follows line 2. Valid values run from `0` up to the file's line count. A value of `0` puts the text at the beginning of the file, and the line count puts it after the last line, so `8` appends to an eight-line list. Once your handler has written the change, the recommended reply is `"The file {path} has been edited."`